Jonas maintains a desktop client for the Model Context Protocol (MCP). A user runs a tool that posts to an outside issue tracker, the server lacks permission there, and Jonas wants to know which messages to expect.

The MCP 2026-07-28 specification gives a non-normative example that uses URL mode elicitation, in which a server asks the user to open a web address:

1. The client sends `tools/call`.
2. The server answers with an `InputRequiredResult` containing an `elicitation/create` request (`mode: "url"`, `url: "https://mcp.example.com/connect?..."`) and a `requestState`, which encodes information about the original request and user.
3. The user consents, authorizes in the browser and retries.
4. The client sends `tools/call` again with the `ElicitResults` and the `requestState`.
5. The server retrieves the token bound to that user and calls the third-party API.

Implementations may adapt this example to their own requirements.